**Q: Our internal tool occasionally gets a 500 when it kicks off a Claude Code routine. Did we send something wrong, and should we just hammer retry?**

A 500 with error type `api_error` from the routine fire endpoint (`POST https://api.anthropic.com/v1/claude_code/routines/{routine_id}/fire`, the experimental API for starting a routine saved in Claude Code on the web) means an unexpected server error occurred. Problems such as a missing `anthropic-version` header or a mismatched token have their own statuses, 400 and 401.

Retry, but with exponential backoff: wait longer between each attempt rather than looping immediately. If the error persists, contact support and include the request ID. Stop retrying as soon as you receive `200 OK`, because the endpoint has no idempotency key and every successful request creates a new session.